An engineering manager at a property-management firm hears two proposals for speeding up the Claude agents that triage maintenance requests. She wants a fair side-by-side trial before choosing.

The Claude Cookbook recipe "Multi-agent teams under latency pressure and budgets" gives her three arms to compare on a team of one lead agent and its helpers:

1. No clock at all.
2. The clock with latency pressure: each agent sees a shared line such as `[elapsed 252s]` before every turn, and one sentence saying time matters ends the task prompt and every helper's brief.
3. The clock with a latency budget: the line reads like `[elapsed 252s / 600s]`, with no added prompt text.

No task is built in, so she supplies her own tools, prompts and question. The default model is `claude-fable-5-1`; on Claude Opus 5 and earlier models the approach has not been fully tested.